**Q: If Claude says a broker statement disagrees with our numbers, how would I find the spot it means?**

Claude cites the page. In the statement-checking use case of Anthropic's guide "The AI Investment Firm", Claude compares broker and administrator statements against the firm's internal numbers, and it cites each discrepancy by page. The comparison belongs to a broader middle-office use case, checking reports, notices and confirms against the firm's records, and the guide counts statement checks among the routine work that agents handle for an operations team.